The `invalid_grant` refresh error in Sign in with Claude (beta) has more than one possible origin. A refresh is the request in which an app uses a stored refresh token to get new tokens for a user. These causes all produce the error:

- The user unlinked the app from their Claude account.
- The user clicked **Log out of all devices** on claude.ai.
- The refresh token expired.
- The refresh token was replaced, for example by a later sign-in with offline access.